**Q: I've built plenty of integrations and just want the runtime order. Which code pieces come into play, and when, during Claude tool use on Bedrock?**

The Claude Academy course on Claude with Amazon Bedrock maps the tool use flow to four code components, which execute in this order:

1. **JSON schema**, included with the request your server sends to Claude.
2. **ToolUse part**, where Claude asks for the external data it needs.
3. **Tool function**, the code your server runs to fetch that data.
4. **ToolResult part**, where the fetched data goes back to Claude.

This is the execution order, which differs from the order in which you build the pieces. Developers often write the tool function first, even though it runs third.